**Q: Occasionally Claude Sonnet 5.5 says ``Invalid `signature` in `thinking` block`` after we rewrite old messages. Why not every time?**

You're hitting the history-editing check for preserved thinking, which covers Claude Sonnet 5.5 thinking blocks. It fails when the system prompt, the tool list or an earlier message changed after a thinking block was produced. With `prefix_mismatch_behavior` unset, a request that fails the check might or might not get the 400, so a success doesn't show that your edit was safe. One remedy is `thinking.block_binding.prefix_mismatch_behavior: "drop_block"` under beta `thinking-binding-controls-2026-08-01`, available on the Claude API, Claude Platform on AWS, Bedrock and Vertex (Foundry is unconfirmed). Claude Sonnet 5.5 accepts `block_binding` only while thinking is on, so it's a 400 alongside `between_tools`.